When a tool call is still running and the model has no other work, the pause is handled by the developer's application rather than by the Claude Messages API. Three events mark the moment to send the follow-up request: a result becomes ready, a `timeout_seconds` value given in the input of the model's `wait` call elapses, or the developer's `max_wait_seconds` elapses. This timing applies to the wait tool, whose type is named `WaitTool20261101`.